A researcher opens his usage screen in Claude Code, sees a failure note above the bars, and considers restarting the whole program. A restart is not the step to take. When `/usage` cannot complete the request for plan limits, most often because the usage endpoint is rate limited, it shows a note about the failure along with whatever usage bars it already has.

His note reads `Showing last-known usage`. That wording means the bars on screen were saved on this machine at some point in the past 60 minutes, so they are recent but not live. To try the request again, he presses `r` while `/usage` is open.